A consultant advises two clients in the same week. One is a bike-sharing company on Claude Enterprise whose engineers use Claude Code with nothing retained. The other is a ticket-resale site that calls Claude Platform from a workspace where prompts and responses aren't stored. Both ask whether they can add their own encryption key and keep things as they are, and the consultant would like to send one reply to both.

The answers differ by product. On Claude Enterprise, an organization can use customer-managed encryption keys (CMEK) and Claude Code zero data retention (ZDR) together, so the bike-sharing company can have both. On Claude Platform, CMEK and legacy zero data retention (Legacy ZDR) can't share a workspace. The ticket-resale site can attach a key only to a workspace with Standard data retention (30 days) or one that uses Enterprise Frontier Safeguards (EFS, in beta).